A bare `ant apply --yes`, with no path after it, reconciles only the files that the lockfile `claude-lock.json` already tracks. In CI this means the `ant` CLI skips any resource file that was just added, and the matching Claude API resource is never created. After a merge to the default branch, run the command with the project directory named, so that new files are picked up as well:

```bash
ant apply --yes .
```